At a university, a dashboard tracks a course-planning plugin, and one version suddenly shows `scan_unavailable`. The developer cannot tell whether that version was never checked or results are temporarily missing. In the Plugins API on Claude Platform, when content scan results are unavailable, every scanned version in a response reads `scan_unavailable`, even one whose scan is `completed`. Comparing versions separates the two cases:

1. Read the version again after a few minutes, and act on the result if it changed.
2. If it did not, list the plugin's versions. A different result for this version there is the one to act on.
3. If another scanned version in that list does not read `scan_unavailable`, this version's scan could not run, and it needs a new scan.
4. Otherwise results might still be unavailable. Do not upload, and return to the first step.